`statusLine` (a custom status line) and `fileSuggestion` (a custom command behind `@` autocomplete) behave differently in Claude Code once they are narrowed to managed settings, for example by `allowManagedHooksOnly` or `--safe-mode`. Claude Code skips the value you configured and gives no warning about it. What happens next depends on your organization's managed settings. If they leave `statusLine` unset, the status line is disabled. If they leave `fileSuggestion` unset, `@` autocomplete uses the built-in file suggestion.